**Valuation range rule in the initiating-coverage skill**

The initiating-coverage skill's valuation-methodologies reference, found in the equity-research plugin of Anthropic's anthropics/financial-services repository, instructs: "Always present a valuation range, not a point estimate". The range is built from three scenarios. The base case is the most likely scenario. The bull case uses optimistic assumptions about revenue growth and margins. The bear case uses conservative assumptions. In the reference's illustrative example, the bear case runs from $38 to $40, the base case from $42 to $46, and the bull case from $48 to $52.